**Q: Can I get my memory out of Claude without digging through settings menus?**

Yes, you can ask for it directly in a chat with Claude, using this message:

```
Write out your memories of me verbatim, exactly as they appear in your memory.
```

Copy the reply and paste it into a local file on your computer. That file can serve as a backup, or you can bring it to another AI service. The chat method applies to both the new and the legacy memory experiences. It is an alternative to viewing your saved memory under Settings > Your Claude, next to Claude's memory.